**How do I get Claude to answer from my own documents, and from what's on the web right now?**

Three capabilities on the Claude Platform cover this. Files lets you upload documents and reference them across conversations. Citations grounds Claude's responses in source documents. For information that lives online, web search and fetch bring current data from the web into Claude.

A research assistant, for instance, could draw on all three: reports uploaded through Files, answers grounded in those reports through Citations, and up-to-date information brought in by web search and fetch. Anthropic lists each of them among the capabilities available when building with the Messages API.